# How to follow Claude Security changes with the Compliance API

The Compliance API endpoint `GET /v1/compliance/activities` accepts an `activity_types[]` filter, which lets you pull only the Claude Security events you want. It cannot be combined with `exclude_activity_types[]`.

1. **Select the finding types.** `claude_security_finding_updated` means a finding was resolved or reopened. The actor is either a user or an automated Claude Security process, which appears as a system actor whose `service` field names the process. `claude_security_finding_deleted` means a user permanently deleted a finding.

2. **Add repository changes.** Within a scan project, `claude_security_scan_project_asset_added` and `claude_security_scan_project_asset_removed` track repositories coming and going. `claude_security_scan_project_asset_updated` tracks edits to a repository's scan settings, such as branch or directories. `claude_security_scan_project_ownership_transferred` shows ownership passing to a member of the organization.

3. **Include knowledge documents.** A scan project's documents, such as its threat model, produce `claude_security_knowledge_document_created`, `claude_security_knowledge_document_deleted` and `claude_security_knowledge_document_updated`. When an earlier version is written back as the newest one, the type is `claude_security_knowledge_document_version_restored`.

4. **Cover tokens.** Personal access tokens for the Claude Security API produce `claude_security_access_token_created` and `claude_security_access_token_revoked`. The second is incomplete, because some revocations, such as those made outside Claude Security, are not logged.

5. **Send the request and page** until `has_more` is `false`. This example asks for the two finding types:

```
GET /v1/compliance/activities?activity_types[]=claude_security_finding_updated&activity_types[]=claude_security_finding_deleted
```

Your own polling is logged too. Each Compliance API request automatically generates a `compliance_api_accessed` activity, and the filter above keeps those entries out of the results. A different type, `compliance_review_case_responded`, records a customer's response closing a review case through the Compliance API.